A tool call may need permission while falling outside the tools a workflow step has allowed. The CLAUDE.md of anthropics/claude-agent-sdk-typescript says that such a call goes ahead only after passing Claude Code's safety review, provided the step is in auto permission mode. Coding agents are still told to limit allowed tools to what the job needs and not to drop an existing `--disallowedTools` list. The mode is set with this flag:

```
--permission-mode auto
```